**I saw a Datadog logs hostname in the host list. Are my self-hosted Claude Code runners sending metrics there by default?**

They aren't. `http-intake.logs.us5.datadoghq.com` receives Anthropic operational metrics on port 443, and this is off by default in Claude Code self-hosted environments, which run cloud sessions on runners inside your network and are in public beta on Team and Enterprise plans. Metrics go to that host only when this variable is set:

```bash
CLAUDE_CODE_BYOC_ENABLE_DATADOG=1
```

Allow the host only if you set the variable. It is distinct from `browser-intake-us5-datadoghq.com`, which receives error-report uploads under its own conditions.